**Model IDs added to the Anthropic Python SDK, April to July 2026**

`claude-opus-4-7` gained support in Anthropic Python SDK version 0.96.0 (2026-04-16). `claude-opus-4-8` followed in 0.105.0 (2026-05-28). Version 0.108.0 (2026-06-09) added two models at once, `claude-mythos-5` and `claude-fable-5`. `claude-sonnet-5` arrived in 0.114.0 (2026-06-30), and `claude-opus-5` was added in 0.120.0 (2026-07-24).